**We're moving self-hosted Claude Managed Agents from EKS to AKS. What carries over from our sandbox node setup, and what changes?**

The marking on the nodes is identical on both:

- Label: `cma.anthropic.com/sandbox-node=true`
- Taint: `cma.anthropic.com/sandbox-node=true:NoSchedule`

The isolation underneath differs. On Amazon EKS you have a node group where gVisor's `runsc` is registered as a containerd handler named `runsc`, and the chart registers the `gvisor` RuntimeClass against that handler. On Azure Kubernetes Service, the equivalent is a node pool with Pod Sandboxing, carrying that same label and taint. Switch `platform` in `cma-values.yaml` from `eks` to `aks`, and test the chart on your AKS cluster before agents do real work on it.